**Q: Steps to add VAT ID during Claude Pro signup?**

The process is the same for Claude Pro, Max, and Ultra subscriptions:

1. Enter your address information in the signup flow.
2. Look for the optional Tax or VAT ID field, which appears if your address is eligible for tax purposes.
3. Type your Tax or VAT ID into that field.
4. Continue. When the ID is entered correctly, you can proceed with the signup.

The address comes first because the field depends on it. Whether you are offered the field at all varies with your location.